**Three policy objects with no fields**

Choosing a permission policy for a tool on a Managed Agents agent on Amazon Bedrock involves three optional objects, and the schema gives none of them any fields of their own. They are `always_allow`, `always_ask` and `auto`. The Anthropic Terraform provider's `anthropic_beta_bedrock_agent` resource offers the same trio for a single MCP tool (`tools.mcp_toolset.configs`), for an MCP server's defaults (`tools.mcp_toolset.default_config`) and for a single memory tool (`tools.memory_toolset_20261030.configs`), each time inside `permission_policy`.

```terraform
configs = [{
  name              = "memory_write"
  permission_policy = { auto = {} }
}]
```